**Q: Writing a client for Claude Enterprise spend limits. Can I model `scope.type` as a closed enum and throw on anything else?**

Don't throw. In the Claude Enterprise Admin API (public beta, Enterprise plans with usage credits enabled), a scope identifies the level a spend limit is written or resolved at, and `scope.type` is an open string that may gain types. Treat unknown values as opaque and fall through rather than fail. Four types exist today:

- `user`, with `user_id`, matching IDs from the Admin API users endpoints.
- `seat_tier`, with a fully-qualified `seat_tier` such as `enterprise_standard` or `enterprise_tier_1`; more values may be added.
- `rbac_group`, with `rbac_group_id`, when your organization manages limits by group.
- `organization`, with no fields, the organization-wide default.

```json
{ "type": "user", "user_id": "user_01AbCdEfGh" }
```